**Test plan: fixtures for a client that uses Resumable Messages**

Scope: a service that calls `claude-sonnet-5-5` on the Claude API with the Resumable Messages beta (header `resumption-2026-10-08`). The beta lets a paused turn continue in a further request by means of a token. With it enabled, every response has `stop_details`, and each fixture below varies that object together with `stop_reason`.

| Fixture | `stop_reason` | `stop_details.resumption` type | Expected behavior |
| --- | --- | --- | --- |
| A | `max_tokens` | `available` | Resume with the token. |
| B | `max_tokens` | `unavailable` | Take the no-token path. |
| C | `server_timeout` or `pause_turn` | `unavailable` | Take the no-token path. |
| D | `refusal` | `available_on_other_model` | Run no tool calls, and take the fallback path. |
| E | `max_tokens` | an unrecognized type | Don't treat it as resumable. |

Fixtures B and C exist because the stop reason alone never proves that a token is present. All three of `max_tokens`, `server_timeout` and `pause_turn` can arrive with a type other than `available`. The assertion for these cases is that the client routes the turn onward and doesn't discard it: a turn without a token can still be continued, and the feature's troubleshooting guidance covers that case along with requests that fail.

Fixture D covers refusals. The type `available_on_other_model` can appear when a response is refused, and Resumable Messages lets a different model take over the refused turn as a fallback. The test also checks that any tool calls in the refused response are left unexecuted.

Fixture E guards against future change. New resumption types can be added, so the client passes only if it compares the type with `available` and doesn't merely exclude `unavailable`.